**Two new Agent Skills on the way, one for PDFs and one for spreadsheets. What naming styles can I choose from?**

You have three options for the `name` field:

| Style | PDF Skill | Spreadsheet Skill |
|---|---|---|
| Gerund (verb + -ing), suggested | `processing-pdfs` | `analyzing-spreadsheets` |
| Noun phrase, acceptable | `pdf-processing` | `spreadsheet-analysis` |
| Action-oriented, acceptable | `process-pdfs` | `analyze-spreadsheets` |

Anthropic suggests considering the gerund row, because it clearly describes the activity or capability a Skill provides. The other two rows are acceptable alternatives. Take both names from one row, since inconsistent patterns within a skill collection are something to avoid. Pairing `pdf-processing` with `analyze-spreadsheets`, for instance, would mix a noun phrase with an action-oriented name.